**Attach Bundle (Claude Tag, beta organization API)**

Attach Bundle is the endpoint in the Claude platform's beta organization API that attaches a Claude Tag Bundle to a Slack channel or to a Slack workspace.

```
POST /v1/organizations/claude_tag/bundles/{bundle_id}/targets
```

The `bundle_id` in the path names the Bundle being attached. One condition applies to the destination: the channel or workspace must already be set up, since attaching never sets a channel up.